# Decision guide: which credential a Compliance API call needs

Choosing a credential for Anthropic's Compliance API takes two questions: what kind of organization is calling, and which endpoint it wants.

## What kind of organization is it?

| Organization | How it sends requests |
| --- | --- |
| Holds a Compliance Access Key or an Admin API key | Calls `https://api.anthropic.com` with the key in `x-api-key` |
| Claude Models on Google Cloud (Anthropic managed) | Uses the platform's credentials and its base URL without the workspace |
| Claude Platform on AWS | Uses the platform's base URL and credentials |

Organizations in the last two rows do not create Compliance Access Keys or Admin API keys. Their platform credentials are how they read the Activity Feed or call the Safety Cases API.

A standalone Claude Console organization, meaning one that has no parent organization, sits outside any Claude Enterprise tenant. It belongs in the first row and works with Admin API keys.

In all cases the endpoint path falls under `/v1/compliance/*`, and the request includes the `anthropic-version` header, for example with the value `2026-10-21`.

## Which endpoint does it want?

Reach depends on both the type of the credential and its scopes.

- For the Activity Feed at `GET /v1/compliance/activities`, any key works as long as it has the `read:compliance_activities` scope.
- For the Safety Case endpoints, some Compliance Access Keys and Console Admin API keys are accepted.
- For reading a flagged message, the credential is an access token, not a key.
- For every remaining endpoint, the caller needs a Compliance Access Key with the scope relevant to that endpoint.